**Why `[12 3]` still fails in the Anthropic TypeScript SDK's partial JSON parser**

Input such as `[12 3]` places two scalar values, here two numbers, next to each other without a comma, which is invalid JSON. Passing it through the vendored partial JSON parser in `@anthropic-ai/sdk`, the Anthropic SDK for TypeScript, does not make it valid: `JSON.parse` still fails on it. The neighbouring values are not merged into one. The function responsible for holding them apart is `generate`, as locally changed in `parser.ts` under `src/_vendor/partial-json-parser`.